When a notice of proposed rulemaking (NPRM) has its comment window open, a user may need to see the deadlines or settle whether to file a comment. Claude's Regulatory Legal plugin handles this with a skill that goes through the open comment periods, keeps a log of decisions and follows each deadline. That skill is `comments`, reached with the command `/regulatory-legal:comments`.